The OAuth tokens of a connection in Claude Platform OAuth (beta) are the access token that `auth.claude.com` returns for it and the refresh token that comes with `offline_access`. A connection is the record of a link to your app. What the access token may bill depends on the kind of link: a customer's token bills that customer alone, and a sign-in connection's token can't bill anyone.